**Q: How does a request from Claude end up at the right backend when several MCP servers share one tunnel deployed with Helm?**

The subdomain selects the backend. In the chart's `values.yaml`, `gateway.config.routes` holds one entry per upstream MCP server, mapping a name to the URL where that server listens:

```yaml
gateway:
  config:
    routes:
      docs: http://docs-mcp.internal:8080
      search: http://search-mcp.internal:8080
```

Claude reaches each server at `<name>.<your-tunnel-domain>`, so these two are served at `docs.<your-tunnel-domain>` and `search.<your-tunnel-domain>`. Each upstream server has to be running already and reachable from the cluster at the address you configure. MCP tunnels on Claude Platform are a research preview that you request access to.